**Code review flagged my `if "Missing required scopes" in message` check. Why?**

*It passes every test, and the wording hasn't changed since I wrote it.*

Your reviewer is right. In the Claude Compliance API, the HTTP status code and the `error.type` value are part of the API contract, while the message text might be reworded over time. A substring check keeps working only as long as the wording stays the same. Branch on the contract fields instead, as in this Python sketch, where `status` is the HTTP status and `body` is the parsed JSON:

```python
if status == 403 and body["error"]["type"] == "permission_error":
    ...
```

Messages are stable enough to copy into a runbook for people to read. Code needs them only for the few responses that share a status and type and carry no `error.details.error_code`.